For an item in a dropdown, Anthropic states a preferred wording to partners who integrate Claude Managed Agents, a feature in beta. Take a settings screen where users pick which assistant handles their request, and one choice runs on Managed Agents. Naming Claude there is optional, and if the partner wants to do it, the branding guidelines allow and prefer the two-word label "Claude Agent".